**Q: "Invalid name" from `claude mcp add-from-claude-desktop`. Fix?**

Give the MCP server a name made only of letters, numbers, hyphens, and underscores, which is all that Claude Code's `claude mcp` commands accept. Claude Desktop is looser and permits characters like spaces and periods. There are two routes:

1. Rename the server in `claude_desktop_config.json`, for instance from `my server` to `my-server`, then run `claude mcp add-from-claude-desktop` again.
2. Skip the import for that server and add it to Claude Code directly under a valid name, with `claude mcp add` or `claude mcp add-json`.

The other servers you selected still import when one fails the name check. Before v2.1.205, the first failure stopped the import.